Shopping by Supraise is a Claude plugin that can set up gifts either once or on repeat. The recipient can be the user, someone the user knows, or a stranger. A gift plan created in Claude stays paused until the user turns it on at supraise.com, and gift plans need a Supraise account.